Claire built a catering-order program that an AI application calls on behalf of office managers. Orders sometimes arrive without a headcount, and her workaround is to guess a number, which leads to wasted sandwiches.

The Model Context Protocol (MCP) gives her program a way to ask the person. The MCP data layer, the JSON-RPC 2.0 based protocol that defines message structure and semantics, includes client features, and these enable servers to elicit input from the user. Claire's program is the MCP server, the side that provides context; the MCP client is the component that keeps the connection for the AI application. Servers can request input from the client through the Multi Round-Trip Requests pattern. Claire can have her server elicit the missing headcount from the office manager before placing the order.